Input rewritten by a before hook gets no second check from the SDK. In the beta browser toolset of Anthropic's Python and TypeScript SDKs, the URL policy, the file policy, and `confirm` have already run by then, so a URL altered in the hook is not put through the URL policy again. A before hook is the code in your driver's `execute` override that precedes the parent's `execute` call.